A chief executive has carried a product idea in the back of his head for years, but his developers are committed to other work. Do leaders in his position ever build such things themselves? In an Office Hours interview, Boris Cherny, creator of Claude Code, asked who produces prototypes at Spotify: engineers, or mostly designers and product managers. Niklas Gustavsson, Spotify's Chief Architect and VP of Engineering, answered, "It's everyone, up to our co-CEOs," who had prototypes in Spotify's internal app store for prototypes at the time. He said a bunch of senior executives had built good ones. Their engineering teams could have built the ideas but were focused on other things, so prototyping let the executives try something sooner and get a touch and feel for it. Gustavsson said it "allows you to test out an idea in a day instead of weeks or months."